**A conversation: two engineers discuss trying Claude Opus 5.5 for a repository-wide refactor**

**Priya:** Our refactoring agent runs on Claude Opus 5. What would we gain from `claude-opus-5-5`?

**Marek:** Claude Opus 5.5 launched on September 22, 2026, for long-running agentic coding and knowledge work. It came with a 1M token context window and 128k max output tokens. The launch price was $4 / $20 USD per MTok, meaning per million tokens, where Claude Opus 5 was $5 / $25 USD.

**Priya:** We call the Claude API directly, but the data team uses a cloud provider.

**Marek:** The launch covered the Claude API, Claude in Amazon Bedrock, Claude Platform on AWS, Claude Models on Google Cloud (Google managed) and Claude in Microsoft Foundry. Fast mode was announced for it the same day on the Claude API, as a research preview.

**Priya:** For trivial renames we send `thinking: {"type": "disabled"}`. Can that stay?

**Marek:** No. Adaptive thinking is always on in Claude Opus 5.5, and that value returned a 400 error from launch. So did `thinking: {"type": "enabled", ...}`. Leave the `thinking` field out and use the effort parameter to control how deeply it thinks.

**Priya:** We also force the model to call our patch tool.

**Marek:** That has to change as well. The `tool_choice` types `any` and `tool` returned a 400 error on Claude Opus 5.5, just as on Claude Fable 5.1. Use type `auto` together with strict tool use, which keeps tool inputs conformant to the schema.

**Priya:** Then the trial needs three edits: the model ID, no `thinking` field, and `auto` with strict tool use.